**Q: We already have integrations pulling data from Claude Enterprise through the Compliance, Analytics and Admin APIs. I assume we need to issue fresh keys once we turn on Chat and Cowork unified?**

No new keys are needed. The Compliance API, the Analytics API, and the Admin API all work with the new unified Claude experience using your Enterprise organization's existing access keys. The unified experience is the Enterprise feature that combines chat and Cowork in a single conversation, and admin settings label it Chat and Cowork unified.

The Compliance API covers conversations that take place in the unified experience, and the Analytics API covers its analytics. All three APIs are listed under Organization settings.